# Decision guide: working with an organization's Claude Code managed settings configuration

The Claude API's beta organization section exposes two values for Claude Code managed settings: the mode and the RBAC Group order (RBAC means role-based access control). The questions below match common needs to an endpoint or an object.

**Do you want to see how the organization is set up?** Call Get Claude Code Managed Settings Configuration, which retrieves the mode and the RBAC Group order.

```
GET /v1/organizations/claude_code/managed_settings/configuration
```

**Is only one of the two values changing?** Send a `POST` to the same path. This is Update Claude Code Managed Settings Configuration, and it can change the mode alone or the RBAC Group order alone.

```
POST /v1/organizations/claude_code/managed_settings/configuration
```

**Are both values changing?** The update endpoint covers this case too. It changes the mode and the RBAC Group order in one atomic write, so two separate requests are unnecessary.

**Which object expresses the mode as a parameter?** The parameter type is `BetaClaudeCodeManagedSettingsModeParam`, and it takes one of two objects:

- The organization mode uses `BetaClaudeCodeManagedSettingsOrganizationModeParam`, which carries `type: "organization"`.
- The RBAC Groups mode uses `BetaClaudeCodeManagedSettingsRBACGroupsModeParam`, which carries `type: "rbac_groups"`.

As an example, an administrator who wants the RBAC Groups mode and a different group order could first read the existing values with the `GET` endpoint. A single `POST` would then change both. The mode parameter that matches this choice is the object whose `type` is `"rbac_groups"`.